In early December 2026, a software developer finds that synced plugins no longer work when he uses the Code tab in Claude Desktop. A colleague in operations reports the same thing in Cowork. Both already knew that synced plugins were unavailable to them in chat.

The explanation lies in a Claude Enterprise switch named "Plugins and skills", which their organization has off. According to Anthropic's Claude changelog, since November 30, 2026, Enterprise organizations with that switch off have synced plugins blocked in Cowork and in the Code tab in Claude Desktop. The block already applied in chat, and it now reaches these two places as well. The condition to check is the state of the "Plugins and skills" switch, since the block applies to organizations where it is off.